**Claude's code execution calls my slow tool. Can I answer with `status: "running"` there too?**

No. Programmatic tool calling, server tools and the MCP connector can share a Claude Messages API request with async tools, but their own calls can't be async.

A `tool_use` block whose `caller` field names code execution came from Claude's code and needs a final result. The code waits about 4 minutes. For longer work, send a final result within that time saying the work continues, and let Claude fetch the output with a later call. To avoid this, set the slow tool's `allowed_callers` to `["direct"]` or omit the field. Claude then calls it directly, and a direct call can be async.